# Troubleshooting resumed streams in the Claude Messages API

These entries concern apps that recover from an interrupted streamed reply by sending Claude the saved text and asking it to continue. That recovery works for text only, on Claude 4.6 and later models.

**The reply shows "and distri butes".** The join added a space at a break that fell inside a word. Saved text ending in "and distri" followed by "butes" needs nothing between the parts.

**The reply shows "appears asa single".** Here the break fell between two words, and "appears as" plus "a single" needed a space. No fixed rule of always or never adding a space handles both cases. In languages that put spaces between words, removing the last saved word before resuming ends the guesswork. The space goes back at the join unless the resumed text starts with a space or punctuation.

**A leftover word sits at the seam on screen.** The app removed the last word from the saved text, but the user's display still holds it. Claude 4.6 and later models may continue with that word or with a different one. Replace the displayed text with the joined reply instead of appending to it.

**A phrase appears twice.** Resumed text from these models occasionally repeats a phrase. Run the resume logic against questions like those the app's users send.

**The reply cannot be completed.** Either too little text arrived to resume from, or the second stream stopped without finishing. The app can offer to send the user's question again. When the `stop_reason`, the value that says why Claude stopped, is `refusal`, clear the text from the screen as well.